Teams using Segment, Amplitude, Mixpanel or PostHog are among those covered by a Claude marketplace plugin that writes SDK wrapper code for analytics tools. The plugin's own listing gives the number of supported platforms as "25+" and describes the generated code as production-ready. That plugin is Product Tracking Skills, a workflow for product analytics instrumentation.